Federation rules (`fdrl_...`) sit between two other Workload Identity Federation (WIF) resources on Claude Platform: a federation issuer (`fdis_...`), which registers an OIDC identity provider, and a service account (`svac_...`), which is a non-human identity. A rule names one issuer, states `match` conditions and sets a `target`. A JWT can mint a token through the rule only if that issuer produced it and it satisfies the conditions. The minted token then acts as the rule's `target`.